An office manager helping a colleague shop for a used car likes to know what an add-on contains before anyone installs it. He asks a simple question: how many functions does the car-shopping add-on give Claude, and what are they called?

The add-on is the CarGurus plugin, and its page in the Claude marketplace answers under the heading "Tools". CarGurus provides two tools, with these exact names:

```
vehicle-listing-detail
vehicle-listing-search
```

Both names begin with `vehicle-listing`, and they differ in the last word: one ends in `detail` and the other in `search`. The same marketplace page describes what the plugin does overall. It searches vehicle listings by specific criteria or broader needs, and it lets users explore matching listings with photos, full vehicle specifications, safety information and dealer details.